A manufacturer runs the containers that link Claude to its factory scheduling tools. One plant uses a Kubernetes cluster and another uses a single host with Docker Compose. In both places the containers can open connections to any address, and the platform engineer wants to fence them in.

For MCP tunnels on Claude Platform (research preview), two components of the tunnel stack should have limited network reach: the proxy and cloudflared. Each should be able to reach only the destinations listed in the MCP tunnel network requirements.

How the limit is enforced depends on the deployment. On Kubernetes, the engineer uses NetworkPolicy. On Docker Compose, host firewall rules do the job. The first plant therefore gets a NetworkPolicy and the second gets firewall rules, both built from the same list of required destinations.